**Lookups that wait far too long**

An accounting app reconciles invoices with a custom ledger lookup tool. The client collects tool requests and handles them only when the session goes quiet, so some lookups sit unanswered for long stretches.

In Claude Managed Agents (beta), the reconciliation is a workflow run, whose agents work in separate session threads. The session can stay `running` while other threads work, so waiting for `session.status_idle` delays a blocked thread. A thread's tool call or confirmation request arrives on the primary stream, with `session_thread_id` naming the thread. Answer on arrival, passing the event's `id` as `custom_tool_use_id` for a result or `tool_use_id` for a confirmation. In Python, with the app's own `call_tool` function:

```python
for event in stream:
    if (
        event.type == "agent.custom_tool_use"
        and event.evaluated_permission == "allow"
    ):
        result = call_tool(event.name, event.input)
        client.beta.sessions.events.send(
            session_id,
            events=[
                {
                    "type": "user.custom_tool_result",
                    "custom_tool_use_id": event.id,
                    "content": [{"type": "text", "text": result}],
                },
            ],
        )
```

This fragment handles allowed calls only.